**Q: I just invited Claude to our Slack channel. What's a quick way to confirm it's really set up?**

Ask it about the channel itself. With Claude Tag, where Claude is a member of your Slack workspace, run `/invite @Claude` in a channel you already work in, then tag Claude with any short question about that channel's recent work. Look for two signs of success: Claude has replied in the channel, and its answer draws on something already posted there. The second sign matters because Claude reads the channel before answering. The whole exercise takes about 5 minutes. Should no reply arrive, ask whoever manages Claude Tag for the channel to turn Claude on for it.